**Q: I already ran `ant auth login` for the CLI. Do I still need an API key to run the road trip planner quickstart?**

No. The road trip planner, found at `managed-agents/roadtrip-planner` in Anthropic's claude-quickstarts repository, accepts either of two ways to authenticate to Anthropic. The first is `ant auth login`, and the `ant` CLI and the app share that login, so yours already covers both. The second is an API key from <https://platform.claude.com/>, which you supply by uncommenting `ANTHROPIC_API_KEY` in the `.env` file. Whichever route you pick, your organization needs access to Claude Managed Agents, because the app is a chat built directly on a Managed Agents session.